**Do I format the "page loaded" message myself in my driver's `navigate`, or does the SDK? Same question for images.**

You return result objects, and those determine what Claude reads. In a driver for the browser toolset (beta, in the Anthropic Python and TypeScript SDKs), `navigate` returns a `BetaBrowserNavigateResult`. Claude reads it in this form:

```
Navigated to {url} — {title} (HTTP {status})
```

Both image members, `screenshot` and `zoom`, share one return type, `BetaScreenshotResult`. Claude reads either one as a single image block. As with any successful result from a `BetaAbstractBrowserToolset20260801` subclass, a `browser_state` block built from your driver's state report comes at the end.